One struct can serve as both the schema that Claude follows and the value that Rust code receives. Deriving `schemars::JsonSchema` gives the type a schema, and deriving `serde::Deserialize` lets the response become an instance of it.

```rust
#[derive(Debug, Deserialize, JsonSchema)]
struct Meeting {
    topic: String,
    confirmed: bool,
}

// with a Client and request params already built
let response = client.messages().parse::<Meeting>(params).await?;
let meeting = response.parsed_output?;
```

The Claude Rust SDK transforms the schema, sends it to the Claude API as `output_config.format` (the JSON outputs setting), and returns the value in `parsed_output`. All of this happens through `client.messages().parse::<T>()`.